The `flags` binding in Anthropic's On-Call Kit is how Claude reads feature flag state and change history. The kit's deploy-rollout triage reference permits this because flag changes are timeline events exactly like deploys. It also says Claude never touches a flag itself, citing rule 1 of the kit's CLAUDE.md. Once a human has executed each step of a flag ramp, verification is the bounded three-check watch, triage step 9, run against the metric named in the plan.